**Q: I just moved our Claude Security workflow from an API key to a cloud provider, and the scan ran without errors. How do I confirm that it really used the new provider?**

Check the run's log once the scan has finished. For the Claude Security Plugin's GitHub Action, this GitHub CLI command finds the relevant line, with `RUN_ID` replaced by the ID of the workflow run:

```bash
gh run view RUN_ID --log | grep -oE 'ALLOWED: [a-z0-9.-]+:[0-9]+'
```

The output is the one host, with its port, that model requests can reach. Compare that host with the provider you meant to configure to see where the scan's requests went.